A freshly scaffolded Claude Agent SDK project gets two rounds of checks without the developer asking for them. The first depends on the language: Python code receives syntax validation and TypeScript code receives type checking. The second is a run of the appropriate verifier agent, which is `agent-sdk-verifier-py` for Python or `agent-sdk-verifier-ts` for TypeScript. Both rounds are performed by the `/new-sdk-app` command of the Agent SDK Development Plugin.